Testing customer links for a sports-league recap generator, a developer finds that the renewal code crashes on an empty value. Each club's link completed and produced one credential, but the second one, meant for obtaining fresh credentials later, never arrived.

The missing value is a refresh token, and Claude Platform OAuth ties it to `offline_access`. A connection is the record of a link to your app. Its OAuth tokens are the access token that `auth.claude.com` returns for it and the refresh token that it returns with `offline_access`. A link made without `offline_access` therefore yields the access token alone. The recap generator should include `offline_access` when clubs link, and then use each refresh token at the token endpoint, `https://auth.claude.com/v1/oauth/token`.

Claude Platform OAuth is in beta. Its parameters and behavior can change, and it might not be suitable for production use.